The chief information officer of a law firm receives a request from the partners to approve an AI tool. Before a meeting with them, he lists what he wants to understand: where the service runs, how long data is kept, how lawyers sign in, and what can be checked afterward.

Anthropic's deployment guide for the legal industry includes answers to the questions that CIOs and IT leaders ask about Claude. It covers five topics: hosting, retention, privilege protection, SSO (single sign-on), and audit. Four of these line up with his list, and privilege protection is a fifth topic. The answers themselves are in the guide, which Anthropic introduced in its May 15, 2026 article "Deploying Claude across the legal industry." The article names the five topics and links to the guide.